**Reaching Botify data from an AI assistant**

A team that wants answers from its Botify data without opening the Botify platform can get them through an AI assistant instead. Botify says that ChatGPT, Claude and a company's own assistants can all be connected directly to Botify, so that any team member can ask questions and complete work from those tools. The connection that does this is called Botify MCP. Claude users can find it through the Botify plugin, which has a Claude marketplace listing at claude.com/marketplace/plugins/botify.